Ticket sales for Amara's music festival depend partly on Snapchat ads, and her director has asked two things: are all the ads actually being delivered, and how do the results look when sliced up or counted over a different period of credit?

Social Ads by OG, a Claude marketplace plugin that works on live ad accounts, has a `snapchat-ads` component for this. The listing says it covers Snapchat ad accounts, campaigns, ad squads and ads with their delivery and review status, which answers the first question. For the second, it offers performance reports with breakdowns and attribution windows. The component also lists creatives and media, and audiences. If Amara has Claude build a new Snapchat campaign for late ticket sales, it starts paused.